Employees at a logistics firm keep telling the help desk that Claude asks them to log in again sooner than they expected. Marcus, who runs the desk, wants the exact interval so he can put it in his canned reply.

The Claude Compliance API reports it. He calls `GET /v1/compliance/organizations/{organization_id}/settings` with the organization's UUID and looks for `account_session_duration_seconds`. This integer setting is the number of seconds after which members must sign in again, and it corresponds to the admin setting "Shortened session length".

```json
{"type": "integer", "name": "account_session_duration_seconds", "value": 28800}
```

An example value of 28800 would mean eight hours. A null value means no limit is in force. The endpoint returns the enforced state after all policies are applied, which may differ from what is configured in the admin console.